# Decision guide: changing, ending or replacing an MCP SEP

A Specification Enhancement Proposal (SEP) for the Model Context Protocol (MCP) can run into trouble at several points in its life. The correct move depends on its status and on who wants the change. The sponsor mentioned below is the Maintainer or Core Maintainer responsible for the SEP's status.

| Situation | What to do |
| - | - |
| Core Maintainers rejected the SEP | Revise it against the recorded feedback and resubmit, or answer it with a competing SEP. |
| You found a problem and the SEP is not yet Final | Raise it on the SEP's pull request. |
| The SEP is Final and the specification now differs from it | Follow the specification, and report any problem as an issue against the specification. |
| The author wants to drop the proposal | On the author's request, the author or the sponsor sets `withdrawn`. |
| A new SEP replaces an older one | The new SEP carries a `Supersedes:` header line, and the older one is set to `superseded`. |
| The author has no time left for the SEP or cannot be reached | Ownership may pass to a new author. |
| You dislike where the author is taking the design | Write a competing SEP. |

Two rows need more explanation. A Final SEP is a frozen record of the design as it was accepted, so editing it is not the way to correct a later divergence. The specification governs in that case.

Transfer of ownership is tied to the author's availability. The original author may stay on as co-author if they wish, and disagreement over direction never justifies a transfer.